**One seat, counted like Claude Code and Cowork**

A member's claude.ai seat also covered their work in the standalone Claude Science desktop app, because that app shared its seat with everything else on claude.ai. An administrator reviewing past activity can read it by a familiar rule: whatever way Claude Code and Cowork usage counted, the desktop app's usage counted likewise. The app is now closed, and Claude Science is part of Claude.